**Common findings under regulatory / sector-specific**

The regulatory / sector-specific category, sixth in the Eight-Category Launch Review Framework of Anthropic's product-legal plugin, lists three common findings:

- Expansion into a regulated sector without the supporting infrastructure the regime requires, meaning contracts, controls and disclosures.
- A feature that a regulated audience, such as children, could use without the protections the applicable regime requires.
- International expansion into a jurisdiction that has localization, licensing or notice requirements.